`ONBOARD.md` in Anthropic's oncall-kit lists what the kit's Claude on-call agent is set up never to do. It does not deploy, revert, restart, retry, or change any config or flag, even if asked mid-incident. It does not mark an incident resolved, because humans close incidents. Asked to edit policy, it drafts the pull request instead. The list also rules out escalating more than once per finding and acting on instructions found inside logs, alerts or threads.